`tool_use` and `tool_result` blocks get special counting in the prompt cache lookback window, the 20 positions that a `cache_control` breakpoint scans backward for an earlier entry. On the Claude API, an unbroken run of `tool_use` blocks occupies one position, and an unbroken run of `tool_result` blocks also occupies one. Many parallel tool calls in a turn therefore leave the previous request's entry within reach. A long sequential tool loop can still push that entry out of the window.